**Reading what made a first exchange too large**

Claude Code compares the API's token counts, when reported, with its own size estimate of the conversation. One resulting message calls for smaller files or less pasted text:

```text
Prompt is too long · the request is ~<request tokens> tokens (limit <limit>) and this conversation's own content is most of it. A single-exchange conversation cannot be compacted; start with less content (smaller files or pasted text).
```

The other blames system prompt, tool definitions and attachments, and advises fewer attached files or tools, or less starting context. With no counts available, you get the provider's error following `the provider said:` or a general attribution to those three sources. All these forms indicate a single-exchange conversation, which compaction cannot shrink.